When even listing local sessions, the ones that run on users' machines, fails with a 404 in the Claude Compliance API, the problem may lie with endpoint availability for the whole parent organization and not with any one ID. Customers cannot resolve that state through a different key, scope, or setting. It may pass with time, and a lasting case goes to your Anthropic representative along with the value of the `request-id` response header. The message that identifies this state is `Local sessions are not available.`